**A classifier keeps returning the same answer**

When a custom classifier in Claude Approvals stops producing new results on an unchanged pull request, count how many times it has answered. Three answers on one diff is the point after which a `repo/` classifier, such as `repo/change_risk`, normally just repeats the latest. To get a new run, either change the diff with a pushed commit or merge an edit to its definition (`def.yml`) or its prompt. The feature is a public beta on Team and Enterprise plans.